**Where should most of my effort go when building a plugin agent?**

Put it into the triggering conditions and the system prompt. The agent-development skill in the plugin-dev toolkit for Claude Code plugins (anthropics/claude-plugins-official) ends its implementation workflow with this advice: "Focus on clear triggering conditions and comprehensive system prompts for autonomous operation." Triggering conditions are the "Use this agent when..." statements in the frontmatter `description`, which define when Claude should trigger the agent. The system prompt defines how the agent behaves, and the skill recommends that it cover responsibilities, a step-by-step process, output format, quality standards and edge cases. The stated aim of both is an agent that can work autonomously.